# Lecture notes: the timeline of a federation rule

Workload Identity Federation (WIF) checks your setup at two stages. The first is the creation or update of an issuer or rule. The second is the token exchange, when Anthropic verifies the incoming JWT. Following one rule through both stages shows what each setting does.

## Stage one: the rule is written

The author must supply either `workspace_id` or `applies_to_all_workspaces` set to `true`. A `workspace_id` (`wrkspc_...`) selects the workspace whose quota, billing and rate limits apply to the minted tokens. It must sit in the same organization and count the target service account as a member. The boolean alternative enables the rule across all of the organization's workspaces.

The resource field `token_lifetime_seconds` accepts integers from `60` to `86400` and defaults to `3600`. A value such as `30` or `90000` is rejected at request time.

## Stage two: a JWT arrives

A different lifetime limit now applies. Anthropic subtracts the JWT's `iat` from its `exp` and compares the difference with the issuer's maximum, which is 1 hour unless it has been configured otherwise for that issuer in the Claude Console. A JWT issued for two hours fails under the default.

The JWT must also satisfy the rule's `match` block. Every populated matcher has to pass, so three passes and one failure add up to a rejection. A block with no matchers is never accepted.

## A repeat of stage two

Suppose that the workload submits the same JWT again. With a `jti` claim and the issuer's `check_jti` field at its default of enabled, the second exchange is rejected as a replay, because each `jti` gets one exchange per issuer. Without `jti`, this check does not apply.